**Q: I just disabled a hookify rule. My understanding is that I can keep working and it'll kick in without restarting anything. True?**

True. In Anthropic's hookify plugin, enabling or disabling a rule takes effect immediately, on the next tool use, and no restart is needed. A rule's state is held in the `enabled` field of its `.claude/hookify.*.local.md` file, and the plugin's configure command changes that field between `enabled: true` and `enabled: false`. If you disable a rule that warns about `rm -rf` commands, the change applies from the next tool use onward. The command's confirmation says the same thing: "Changes apply immediately - no restart needed". Newly created rules also take effect on the very next tool use.